**Matching a tool's output to its call in MCP sampling**

When a model asks for the weather in Paris during a Model Context Protocol (MCP) sampling exchange, where a server obtains completions from the client's LLM, the answer has to point back to that call. The link is an identifier. The call, a `tool_use` block such as `{"type": "tool_use", "id": "call_abc123", "name": "get_weather", "input": {"city": "Paris"}}`, sets it in `id`. The reply, a `tool_result` block, copies it into `toolUseId`:

```json
{
  "type": "tool_result",
  "toolUseId": "call_abc123",
  "content": [
    { "type": "text", "text": "Weather in Paris: 18°C, partly cloudy" }
  ]
}
```

Protocol version `2026-07-28` deprecates sampling.